The 16 MiB response limit in Claude Code applies to MCP servers that use HTTP or SSE. Once a response passes that size, Claude Code stops reading and the request fails. The size is measured after decompression, and it applies to one JSON response body or to one event of an event stream. If you maintain such a server, send less data per response, for example by paginating results.